Changing the time window on the Claude for Government Analytics page changes what a CSV export covers, and so does switching between the Anthropic-managed tiers and Self-managed tiers views. One set of numbers ignores the window. In the Summary file, which gives the window's usage totals, any credit figures always reflect the account's most recent state, whether the window is 24 hours or 90 days.